An accountant using her firm's client-meeting site on an old office computer cannot show a spreadsheet, because the attempt fails each time. The firm's developer wants to recognize whether the outdated browser is missing an add-on and, if so, point her to it.

The Zoom Video SDK for Web example in the partner-built Zoom plugin (Anthropic's knowledge-work-plugins repository) handles this case in the `catch` block around `startShareScreen`. If the error's `type` is `'INVALID_OPERATION'` and its `reason` includes `'extension'`, a Chrome extension is required, which applies to legacy browsers. The install link is in `error.extensionUrl`.

```javascript
try {
  await this.stream.startShareScreen(canvas, { audio: true });
} catch (error) {
  if (error.type === 'INVALID_OPERATION' && error.reason?.includes('extension')) {
    console.log('Install extension from:', error.extensionUrl);
  }
  throw error;
}
```

Both conditions must hold, and the example rethrows the error afterward.